**Q: Is there a way to tell Claude once who our company is and how we write to customers, so that every employee doesn't have to repeat it? We're on Claude Enterprise.**

Use organization instructions. They are a block of guidance included in your members' conversations with Claude, acting as the organization's always-on context. They apply on the surfaces that support them. Two kinds of content fit well. Standing facts describe things such as who your organization is and how it is structured. Standing instructions set things such as the tone for customer-facing writing, or a rule for every session, for example citing the source document whenever Claude quotes internal material. Both of your needs, company background and customer-facing tone, belong there.